Who is authorizing whom should be settled before an OAuth grant flow is chosen for a Zoom app. Doing it the other way round, selecting the grant while the actor and tenant model are still unclear, is treated as a common error in Zoom authentication work. That warning comes from the Zoom plugin in Anthropic's knowledge-work-plugins repository, where it appears in the skill named `/setup-zoom-oauth`.